A staff engineer is about to review a troubleshooting guide drafted from his team's past incidents, and he wants to know what a complete one should contain.

In Anthropic's On-Call Kit (the GitHub repository anthropics/oncall-kit), a triage reference covers one failure class and follows a five-part structure:

1. Symptoms
2. First checks
3. Correlation table, with provenance on every row
4. Known causes
5. Escalation

The kit's fictional example, `skills/triage/references/merge-queue.md`, shows the layout filled in. Provenance there means a note of how many times a pattern was seen and in which incidents, such as "seen 2×: INC-109, INC-121". The Mine phase of `oncall-setup` drafts a team's real references in this same structure, so he can check that all five parts are present and that no table row lacks provenance.